Jonas adds an "undo last exchange" button to his writing assistant. It resumes the session from an earlier point, which cuts off what came after. He fears that a stale pointer could one day discard several exchanges when the user meant to remove only one.

The Claude Agent SDK for TypeScript has a guard for this. Version 0.3.223 added the `resumeDropsTurn` option, which is used together with `resumeSessionAt`. A resume with `resumeSessionAt` can truncate the session, and `resumeDropsTurn` declares the turn that the truncating resume intends to drop. The CLI refuses the resume if anything else would be discarded.

Jonas passes both options when the button is pressed: `resumeSessionAt` for where to resume and `resumeDropsTurn` for the turn the user is undoing. His code needs to handle a refused resume, for example by reloading the conversation and asking the user again.